Hours, where it used to be weeks: that is how long Anthropic says it now takes for a publicly released patch to be followed by a working attack. Anthropic also states that attackers are running AI agents today. Both claims appear in its description of a free 90-minute virtual workshop for security staff, "Cyber at the Frontier, Level 1."